**Why two Claude connectors can differ in display and available features**

Two connectors can appear differently in Claude's Connectors Directory, and they can also differ in whether the embedded websites and entry points of their MCP Apps are available. One thing that produces these differences is the connector's label. Verified, Community and Custom each stand for a different amount of review by Anthropic, and that label shapes directory display, discovery and some, though not all, of the connector's abilities in Claude.